# Staffing the research desk: agents, a tool and shared resources

The research-desk workshop in Anthropic's cwc-workshops GitHub repository builds an equity research desk on Claude Managed Agents. A "head of research" agent takes portfolio questions, and filing analysts read SEC filings on its behalf. Act 2, "Staff the desk", creates the staff, and it begins with two stubs in `src/lib/provision.ts`.

The first stub, TODO(workshop-3), defines the filing analyst. The agent receives a multiagent coordinator roster that lists the two specialists plus `{ type: "self" }`, and the edgartools skill is attached to it. The workshop uses this stub to define its term: a "sub-agent" is simply another agent, listed on its coordinator.

The second stub, TODO(workshop-4), defines a custom tool for the head called `dispatch_analysts`. Three things make up the definition: a name, a description that tells the head when to use the tool, and a JSON schema with `tickers` and an optional `focus`. It contains no implementation, because the app's server takes on that role in Act 5.

With both stubs filled, clicking **Staff the desk** on the Setup tab creates the following:

- a Skill, which serves as the manual for pulling SEC data;
- three more Agents: a financials extractor, a risk analyst, and the filing analyst that coordinates those two specialists;
- a memory store named `desk-memory`, which holds the desk's long-term knowledge and is mounted into every session as a filesystem.

All of these are persistent and versioned, and the local file `desk.json` records only their ids.

The head of research already exists from Act 1, and Act 2 updates it instead of replacing it. Because agents are versioned, the head gains its full prompt and the dispatch tool as a new version of the same agent.